An accounting software firm uses the Claude API in two ways. Its product answers bookkeeping questions for client companies, and its own staff run experiments and internal tools. The platform engineer, asked to make each client's traffic distinguishable to Anthropic, wonders where to set this up and whether the firm should register itself too.

User profiles, which attribute API traffic to individual end customers, are created in the organization that serves those end customers. The firm therefore creates them in the organization behind its client-facing product. Staff experiments and internal tools are the firm's own usage, and that needs no user profile.

A separate question is whether the internal usage should have an organization of its own. The firm's Anthropic account team can answer it, and a company without an account team can ask Anthropic support.